A provisional mark on a day's report carries over to the trend in the claude-for-manufacturing plugin: the output point for that day is marked provisional as well. The mark signals that some match behind the planned and actual totals depends on a normalization that no one has approved. A reader learns this from the pulse day record, the per-site daily history stored by `morning-plant-pulse`, whose contract requires the mark whenever `output_provisional` is true.